The Claude Tag option to limit manual changes doesn't freeze a Bundle's repositories. A Bundle gives Claude access to GitHub repositories wherever it is attached in Slack, through a write access list and a read-only list. With manual changes limited, people can still edit both lists in claude.ai. When such an edit and an update from the Claude Tag API touch the same list, the later one wins. That API is in beta and restricted to Claude Enterprise organizations.